After months of looking for work, a laboratory technician has a tally of applications sent, replies received, interviews held and offers made. His career support group has asked him to give a short talk, and he wants one slide showing what became of all those applications.

Pagespool's Sankey Diagram Maker plugin for Claude covers this case, since its marketplace listing names a job search as one example, alongside a budget and energy use. The steps are short: he gives Claude the numbers, and he gets back a Sankey diagram, which traces where something comes from and where it goes using bands as wide as their amounts. According to the listing, the result is meant to be printed or put in a presentation, so it could go on his slide or be handed out on paper.